**Q: Where do my answers about our systems end up in Claude for Manufacturing, and how are they labelled?**

Each answer from the Systems step of the onboarding interview is recorded in the profile's `### Systems` section. The plugin's `onboarding` skill has Claude write two things per system: its name, and one of four values. Those values are:

- `live (supported)`
- `live (custom)`
- `file`
- `none`

The step covers four categories (orders and invoicing, design or CAD, maintenance, and documents and email), and any name, or none at all, is an accepted answer for each.